**I spotted `none` as an option for `safeguards_storage` on a Workspace. What is it for, and when did the Ruby SDK get it?**

The value `none` is for zero data retention. Anthropic Ruby SDK 2.23.0, released on 2026-12-18, added it to the `safeguards_storage` field of a Workspace.

Because `none` arrived in that release, 2.23.0 is the first version of the Ruby SDK to include it. If you have Ruby code that branches on a Workspace's `safeguards_storage` value and it was written against 2.22.0 or earlier, add a case for `none`.